**Getting a mixed set of paused runs moving again**

Consider a Claude Managed Agents (beta) session holding two paused dynamic workflow runs, one paused by your interrupt and one by the budget. The interrupted run might not respond to a budget change, so it calls for a `user.message` that asks the agent to resume. The other restarts when you raise or remove the budget, and the session then reports `running` unless some call awaits your client. Every run resumed by the budget change announces it, even with no thread previously working, through `workflow_run.status_running`.